Heating technicians query service histories through a C# app, and its developer plans to intervene whenever Claude requests a lookup while leaving final answers alone. The C# SDK's beta tool runner for the Claude API manages the tool loop and yields every response to your code.

```csharp
var runner = client.Beta.Messages.ToolRunner(
    new MessageCreateParams
    {
        Model = Model.ClaudeOpus5_6,
        MaxTokens = 1024,
        Messages = [new BetaUserMessageParam { Content = "When was boiler 12 serviced?" }],
    },
    [serviceHistoryTool],
    maxIterations: 10
);

await foreach (var message in runner)
{
    var toolUseBlock = message
        .Content.Select(block => block.TryPickToolUse(out var toolUse) ? toolUse : null)
        .FirstOrDefault(toolUse => toolUse is not null);

    if (message.StopReason != "tool_use" || toolUseBlock is null)
    {
        continue;
    }
    // Take over message history here.
}
```

The arguments come in a fixed order: request parameters, tool list, iteration cap. The guard handles turns with nothing to run. When the stop reason isn't `tool_use`, or `TryPickToolUse` finds no block, `continue` leaves state untouched so the loop exits normally.